So that a user can modify a finished chart, Claude hands over the Python code that produced it, along with ideas for variations: another chart type, another grouping, or a zoomed time range. The chart itself is shown to the user and stored in the current directory as a descriptively named PNG file. These actions form the sixth and last step of create-viz, the visualization skill in the Data Analyst plugin of Anthropic's knowledge-work-plugins repository.